**If my project chat is set to Skip all approvals, do its threads skip approvals too? And can Claude click "approve" for them? This is Claude Desktop on third-party (3P).**

No to both. A thread is a task that Claude starts from the project chat for one piece of work, and it generally begins in the project chat's permission mode. **Skip all approvals** is the exception: a thread never starts in that mode, even when the project chat uses it.

Approval prompts in a thread are answered only by the user. Claude in the project chat starts threads and reads what they write, but it doesn't answer a thread's prompts on your behalf. When a thread asks for approval, you are the one who has to respond.